**Upload a plugin** is the Claude Tag admin option for adding a plugin from an archive file rather than syncing a skills repository from GitHub. A plugin bundles one or more skills, the instructions that teach Claude a specific tool or process. Open **Organization settings > Plugins & skills**, click **Add**, and choose **Upload a plugin**. The path differs when your organization settings list **Policy** as its own page: in that case open **Plugins**, click **Add plugins**, and choose **Upload a file**.